**Q: Doesn't importing a client config into the MCP Inspector replace my whole server list? I have entries I can't lose, and one has the same id as a server in the file I'm importing.**

An import merges; it doesn't replace. Servers brought in through **Add Servers** are merged into the active catalog, which is the MCP Inspector's writable server list. When an imported server's id is already taken, the Inspector leaves the decision to you: overwrite the existing entry, skip the imported one, or rename it. For your clashing id, pick skip or rename if the existing entry should stay as it is.